# Pairing session: a first call to the Plugins API

*A new developer and a colleague at a Claude Enterprise organization work through a Python SDK script.*

**New developer:** Is this all it takes to see our plugins?

```python
client = anthropic.Anthropic()
plugins = client.organization.plugins.list(owner_type="organization", limit=20)
for plugin in plugins:
    print(f"{plugin.id}: {plugin.name}")
```

**Colleague:** Yes. You get the plugins in the organization's own marketplaces, starting with the newest. A marketplace is a container of plugins.

**New developer:** We have more than 20. Do I lose the rest?

**Colleague:** No, `limit` is the page size. The raw response puts plugins in `data` next to a token such as `"next_page": "page_xK9f2LqT7vNw3pRzBd8sHy"`, and your loop fetches more pages automatically.

**New developer:** What else is on each plugin?

**Colleague:** Take a sample `sales-toolkit` plugin. Its `owner` is `{"type": "organization"}`, its `marketplace_id` starts with `marketplace_`, and `created_by` is an `api_actor` with an `apikey_`-prefixed `api_key_id`. It shows `organization_installation_preference` as `"available"`, with `organization_installation_preference_inherited` set to `true`, and `reach` as `"remote"`. Its `content_scan` is `{"status": "completed", "assessment": "pass", "reason": null}`. The `components` are a `skill` and an `mcp_server`, and the second has a `null` `description`, so handle that case.

**New developer:** My key has `read:org_audit`, not `read:plugins`. Do I need another?

**Colleague:** Not for this. Endpoints that ask for `read:plugins` also accept `read:org_audit` or `read:compliance_org_data`. Two limits apply. Neither of those can validate a marketplace, and `read:compliance_org_data` opens the `GET` endpoints only while the Compliance API is on.